Deciding where an AI tool has really solid information to offer, and where a human has to step in, is among the largest product questions that the National Domestic Workers Alliance takes up with its council of workers. Senior director of product Laura Liibbe raised the point when Anthropic asked how the organization's tool handles questions that AI shouldn't answer at all. Her answer was guardrails, and the tool they apply to is Ask Aya, which runs on Claude and serves nannies, house cleaners, and home care workers.